**Q: Timeout for a prompt hook in a Claude Code plugin: 5 seconds is about right, yes?**

That is shorter than recommended. The hook migration guide in the plugin-dev toolkit's hook-development skill says an appropriate timeout for prompt-based hooks, the kind where an LLM judges written criteria, is usually 15-30 seconds. The value of 5 shows up in the guide's hybrid example on a command hook that runs a quick script, while the prompt hook beside it is set to 15:

```json
{
  "type": "prompt",
  "prompt": "Deep analysis of bash command: $TOOL_INPUT",
  "timeout": 15
}
```

Setting this timeout is one of the steps on the guide's migration checklist.